**I just joined a team and have no idea who owns which system or what relies on what. Can the incident.io plugin for Claude answer that kind of thing?**

Those questions belong to the plugin's `architecture` skill. It answers questions about how the organisation's own systems are built and run. That includes what a system is, who owns it and where it runs. Dependencies are covered in both directions: what a system depends on, and what depends on it. The skill also handles the real names of things. Answering is its job, while writing and maintaining architecture docs falls to a separate skill in the same plugin, `architecture-author`.